**Cancelling an MCP request by disconnecting**

To cancel a request over the Streamable HTTP transport, a Model Context Protocol (MCP) client closes the SSE stream that carries the response. This behavior was established by SEP-2575 in revision 2026-07-28 of the specification. On the server side it is a MUST-level rule that a client disconnect counts as cancellation. A server should not wait for a separate message to confirm it, because no `notifications/cancelled` is required or expected in this case.